Jonas is adding a cloud provider as a second destination for his team's Claude Code requests, with a custom address. He notes in the runbook that every outbound call has its resolved address checked before connecting.

That note overstates what Claude apps gateway does. Its server-side request forgery (SSRF) guard resolves DNS, blocks dangerous addresses, and pins the connection for requests to the identity provider, OTLP collectors, and `provider: anthropic` upstreams. Upstreams other than `provider: anthropic` get a different check. When the gateway loads the config, it refuses a `base_url` that names a blocked address, such as a link-local or cloud-metadata address, or a metadata hostname. After that, the provider's SDK connects without the DNS check.

Jonas's runbook should say that this upstream's `base_url` is vetted at config load, and that the address it resolves to isn't checked when the SDK connects.